**Q: What gets reported back to me at the end of the operations and statistics step in Anthropic's clinical-trial-protocol skill?**

The skill, from the healthcare plugin, tells Claude to close Step 4 with a concise summary. It covers the intervention name, protocol version and date, Step 4 completion status, the sections generated, the operations file and its size, the sample size results, a DRAFT disclaimer, and the next step of proceeding to Step 5 for final concatenation. The example summary presents the sample size results this way:

```
📊 Sample Size Calculation:
  • Primary Endpoint: [Endpoint name]
  • Sample Size Per Arm: [n_per_arm]
  • Total Enrollment Target: [adjusted_n_total]
  • Power: [power]%, Alpha: [alpha]
```